**Is the setup token needed for every Argo CD sync of the MCP tunnel stack?**

*Our Claude Enterprise MCP tunnel certificates were created with a setup token. Since full syncs rerun setup, won't they fail once the token is gone?*

No. When a setup token is how the certificates are created, the setup component makes no API call after its first successful run. Later Argo CD syncs therefore work without the token.

You're right that each full sync still runs the component, unless `setup.skip` is `true` or you use your own server certificate. The condition to check is that the first run succeeded. This answer covers the setup token path only; installs that use their own certificate authority follow different rules for later syncs.